One Claude Console organization under a Claude Enterprise parent can have the Compliance API recording its activity while the parent and the sibling organizations remain unaffected. Its own admins also can't disable the API. This state arises when a linked organization (a workload organization beneath the parent) accepts the terms for Enterprise Frontier Safeguards, abbreviated EFS, and Enterprise Data Controls. Acceptance is what activates the Compliance API and starts the recording, for that organization alone.